**How SEP-2663 relates to SEP-2322**

SEP-2663, the Model Context Protocol's Tasks Extension proposal (created 2026-04-27), allows unsolicited tasks: a server decides per request whether to return an asynchronous task handle to a client that has declared support for the extension. The SEP notes that this choice happens to align with SEP-2322, titled Multi Round-Trip Requests, but that the two proposals are not coupled with one another. SEP-2663 has Final status and is preserved as a historical record, so the current MCP specification is the reference for present requirements.